**Finding the ID of a store that was archived**

Looking up an archived Claude Managed Agents memory store (beta), for instance to delete it later, fails with a plain listing, because the default results leave archived stores out. The listing has to ask for them explicitly. This Python loop prints each store's ID, name and `archived_at` value, with archived stores included:

```python
for memory_store in client.beta.memory_stores.list(include_archived=True):
    print(memory_store.id, memory_store.name, memory_store.archived_at)
```

The switch is `include_archived` set to `true`; C# and Go call it `IncludeArchived`, and Java and PHP call it `includeArchived`.